**Returning readable text and structured data from one Python MCP tool**

A tool result can serve two readers: the language model, which reads text, and an application, which uses JSON directly. A Model Context Protocol (MCP) tool written with the Python SDK (2.4.0 or higher) serves both in a single return statement. Wrap the formatted string in `TextContent(type="text", text=text)`, convert the Pydantic object to JSON data with `model_dump(mode="json")`, and pass both to `CallToolResult`. The weather tutorial's `get_alerts` tool ends like this, with `alerts` as its Pydantic `Alerts` object:

```python
if alerts.alerts:
    text = "\n---\n".join(format_alert(alert) for alert in alerts.alerts)
else:
    text = f"No active alerts for {state_code}."
return CallToolResult(
    content=[TextContent(type="text", text=text)],
    structured_content=alerts.model_dump(mode="json"),
)
```